A team on AWS that wants Claude session history compacted with no opt-in should look closely at which AWS offering it uses. Amazon Bedrock lists compaction (beta) solely through the Messages API, and so does Amazon Bedrock (bedrock-runtime), which means opting in per request. Claude Platform on AWS is different: together with the Claude API and Claude Models on Google Cloud (Anthropic managed), it is one of three platforms listing the always-on version, which is compaction in Claude Managed Agents.